**Drawing a timeline for one Cloud Storage object**

*I'm sketching the life of a Sealed Safety Data object for a design review. We use Enterprise Frontier Safeguards with Google Cloud Storage. I drew "written", then "erased at 28 days". Did I miss anything?*

One step is missing, because the end of that timeline has two events. Sealed Safety Data is the prompts, responses, and model reasoning that Enterprise Frontier Safeguards (in beta) stores in your bucket, encrypted in Anthropic's format. For each object in Google Cloud Storage, draw:

1. **Deletion:** the bucket's lifecycle rules delete the object after it's 28 days old.
2. **Permanent removal:** the rules remove it permanently at least a day after that deletion.

Label the gap between them "at least a day". One day is the minimum, so the second event shouldn't be drawn at an exact time.